Work made in the standalone Claude Science app is not deleted when access to the app ends, Anthropic said on December 15, 2026. That work is saved on the computer or server where the app is installed, not in the user's Claude account. For this reason, Anthropic cannot move it into Claude automatically.